**CRDT sync**

CRDT sync, labelled "Conflict-Free" in the Collaborative Apps guide of the Zoom plugin in Anthropic's knowledge-work-plugins repository, is the guide's high-complexity pattern for synchronizing state in a Zoom App. It pairs Y.js with WebRTC. The guide considers it best for concurrent editing, where participants change the same text or drawing at once, and gives text editors and whiteboards as the typical apps.